**Q: Setup steps for getting Claude Tag to do meeting notes from our call transcripts?**

There are two main steps. First, connect your tracker to the project channel where the call recorder posts its transcripts. Second, give Claude Tag the job as a standing responsibility, meaning an instruction you post once in that channel that Claude keeps following for each new transcript.

For Claude to act without a teammate tagging it, proactive replies (the Respond automatically setting) must be on for the channel, and the recorder must include @Claude in its transcript posts. Only ask for ticket filing if the tracker connection in this channel can create tickets, and name the board when more than one exists.